Is the standard update procedure enough for a scuba school's course-booking agent? Its database schema changes run under a dedicated account, separate from the one that the server uses day to day, and the developer suspects that this matters.

It does. A separate database role for migrations is one of the setups in self-hosted Claude Managed Agents that call for the additional "Customized deployments" steps in Anthropic's upgrade guide, and it is the one trigger that applies on both platforms. The full lists are these:

- **Kubernetes:** the egress gateway, the operator's own sandbox image, the Files API, or a separate database role for migrations.
- **Docker Compose:** agent identity, or a separate database role for migrations.

Any single match means following those steps while preparing the new release, before the maintenance window.